"One folder that covers the whole keeper job" was the first idea from the developer building a Claude assistant for a public aquarium. Feeding logs, water testing and exhibit signage would all share a single set of instructions.

With Agent Skills, the instruction directories that Claude selects by name and description, the recommended order is the reverse. Teams should start with narrow, workflow-specific Skills rather than broad, multipurpose ones. The aquarium might begin with `logging-animal-feedings`, `recording-water-tests` and `drafting-exhibit-signs`. Consolidation comes later, as patterns emerge across the organization: related Skills are gathered into role-based bundles, each containing only what a role needs for its daily workflows. Merging narrow Skills into a broader one should wait until evaluations confirm equivalent performance.